Because online stores routinely paste one paragraph across many products, a catalog audit benefits from grouping the listings that repeat description text into clusters and flagging them. That duplicate check sits alongside four per-product fields, each graded pass or fail with a stated reason: title, description, image alt text, and SEO title and description. Together the five checks make up the scoring of the catalog refresh, the bulk product pass in the `seo-ai-visibility` skill that Anthropic ships in its Small Business plugin.